**Am I right that the Postman plugin's monitoring piece can check private APIs, and that it doesn't make me rewrite my assertions?**

You're right on both points. In the Postman plugin for Claude, `api-monitoring` covers reaching private APIs through a self-hosted runner, and it reuses the assertions in your collection. Its broader purpose is recurring API checks. You would use it to set those checks up, to run a Postman Monitor or diagnose one, and to change a monitor's schedule. Note that access to private APIs is described specifically as going through the self-hosted runner.